Suppose an application keeps its moderation policy as a Python list of category names such as "Hate", "Privacy" and "Self-Harm". Before Claude can decide whether a comment warrants moderation under that policy, the list has to become prompt text with a separate line per category:

```python
unsafe_categories = ["Hate", "Privacy", "Self-Harm"]
unsafe_category_str = "\n".join(unsafe_categories)
```

Anthropic's content moderation prompt for the Claude API begins with the request "Determine whether the following message warrants moderation, based on the unsafe categories outlined below." It then places the comment inside `<message>` tags and the joined string inside `<categories>` tags.